**Before I point my code at our real Access Transparency log, how can I tell offline that the canonicalization is right?**

Check it against three test vectors for the beta transparency log, all derived from the example `anthropic_access` event `activity_01GPXmAhizavrUuoXNn3tzeA`. The first two share one JSON body and differ only in the version byte. The third adds `user_profile_id`, which leaves `0x02` as the only version to rebuild. Confirm that your canonicalizer emits the bodies in this Python test byte for byte and that your hashes match.

```python
import base64, hashlib

body = b'{"accessed_at":"2025-07-08T18:39:58Z","accessor_department":"Trust & Safety","actor":{"email_address":null,"type":"anthropic_actor"},"created_at":"2025-07-08T18:40:00Z","id":"activity_01GPXmAhizavrUuoXNn3tzeA","organization_id":"org_015gtSHLz269eTwgrH8NX5yk","organization_uuid":"25f6429a-3293-49bf-afed-cb312911554b","reason_code":"safety_review","resource_details":{"id":"msg_01HXAMPLE12345678","parent":null,"type":"message"},"type":"anthropic_access","workspace_id":"wrkspc_01PaGUP2rbg1XDh7Z9W1CEpd"}'
with_profile = body.replace(
    b'"workspace_id"',
    b'"user_profile_id":"uprof_01H7Z9W1CEpdPaGUP2rbg1XD","workspace_id"')

def h(version, data):
    digest = hashlib.sha256(b"\x00" + bytes([version]) + data).digest()
    return base64.b64encode(digest).decode()

assert h(1, body) == "6ro7vTcFq+sYDZiiGvZaFetUIoMSLig3DGDrCKK1HFU="
assert h(2, body) == "1iKC1LbEakcNTfp8OwW4LtItQu4+/K/pzaDDLVIA5XE="
assert h(2, with_profile) == "onAlpkDfdXmHPvbffiTpHAgBacf/mJCzTfNDibDrYp4="
```